An events coordinator at a climbing gym once sent a reminder to the wrong list at the wrong hour. Her next campaign is ready in GoHighLevel, and she wants to check the essentials before anything goes out. The schedule-email-campaign skill in the Email Marketing for GoHighLevel plugin is built around that check. It schedules or sends an email campaign in GoHighLevel after first showing four things: the exact subject, the sender, the audience with its size, and the date with the time zone. The audience size lets her notice a wrong list, and the time zone tells her which clock the date refers to. The plugin's listing in the Claude marketplace says that scheduling happens "after your yes," and the skill is meant for requests such as "schedule the newsletter."